What you store at the end of today's check becomes what tomorrow's check is measured against. For the beta Access Transparency log, that means keeping the signed checkpoint you verified and a record of every event you verified, which double as your evidence. The next run, on infrastructure you operate, treats everything the Compliance API sends as untrusted until it verifies against that stored checkpoint and against the log's identifying string, which you build from your organization UUID. That string is called the origin.